**Does timing matter for prompt caching with Claude batches, or only what's in the prompt?**

Timing matters as well. Cache entries expire after their 5-minute lifetime, and an entry that has expired can't produce a hit. With the Message Batches API, maintaining a steady stream of requests is one of the recommended ways to maximize the likelihood of cache hits, precisely because it prevents entries from expiring. Content still counts: every request should carry identical `cache_control` blocks and share as much cached material as it can. Even with good pacing, hits in batches remain best-effort, since batch requests run asynchronously and concurrently.